**Q: My parser reads thread events from Claude Managed Agents on Amazon Bedrock and only looks for `agent.tool_result`. Built-in tool results always use that type, right? A few seem to be missing.**

No, and that assumption could explain the gaps. When you list a thread's events with `GET /anthropic/v1/sessions/{session_id}/threads/{thread_id}/events` on Amazon Bedrock, the outcome of a built-in tool call can show up under either of two event types: `user.tool_result` or `agent.tool_result`. Code that matches only one of them can skip results recorded under the other. Check each event's `type` field against both values and send either one to the same tool-result handling. This endpoint belongs to the beta Managed Agents API (`anthropic-beta: managed-agents-2026-04-01`).